# Questions and answers: Create Workspace on Google Cloud (Anthropic managed)

**Which address creates a Workspace on Google Cloud (Anthropic managed)?**
Create Workspace, the Claude API's beta organization endpoint `POST /v1/organizations/workspaces`, is called on this platform at:

```
https://claude.googleapis.com/v1/projects/$ANTHROPIC_GOOGLE_CLOUD_PROJECT/locations/global/claudeOrganization/invoke/v1/organizations/workspaces
```

**Where does the Google Cloud project go?**
It belongs in the URL path. The example request reads it from the environment variable `ANTHROPIC_GOOGLE_CLOUD_PROJECT` and places it between `/v1/projects/` and `/locations/`.

**What value follows `locations/`?**
The example uses `global`, which gives the segment `locations/global`. The body has its own optional `data_residency` object, whose `workspace_geo` defaults to `"us"` and is immutable after creation.

**Does the JSON body have to be rewritten for Google Cloud?**
The body in the Google Cloud example matches the direct Claude API example and the Claude Platform on AWS example field for field. It holds five entries:

- `name`, the Workspace's name, such as `"Workspace Name"`
- `display_color`, a hex code such as `"#6C5BB9"` that represents the Workspace in the Anthropic Console
- `external_key_id`, an ID that begins with `ekey_`
- `tags`, such as `{"env": "prod", "team": "platform"}`
- `user_profile_id`, an ID that begins with `uprof_`

**Should `external_key_id` be copied from the example?**
The field is optional. It refers to a customer-managed encryption key (CMEK) configuration created with the External Keys API, and it can be set only when CMEK is enabled for the organization. Once a key is attached to a Workspace, it cannot be detached or replaced.

**Is `$ANTHROPIC_API_KEY` used here?**
No. The bearer value is a Google Cloud access token, sent as `Authorization: Bearer $(gcloud auth application-default print-access-token)`.